# Three profitability measures compared in the "Example Capital Research" demo note

A flash note from "Example Capital Research" on Permira's offer for Squarespace sets three measures side by side. The firm is made up, and the note is marked as a synthetic document created for a demo, not a real research note. It is the file `managed-agents/knowledge-wiki/example_data/analyst_note_synthetic.md` in the anthropics/claude-quickstarts repository, where it serves as example data for the knowledge wiki quickstart and its worked example of M&A due diligence.

| Measure | How the synthetic note describes it | FY2023 figure in the note |
|---|---|---|
| Consolidated EBITDA | Uses the Credit Agreement definition | Approximately $252M, the made-up firm's estimate |
| Adjusted EBITDA | The company's own non-GAAP measure | $235.4M, described as reported by Squarespace |
| Unlevered free cash flow | The metric the company's advisors emphasize | None given |

The first two rows are both versions of EBITDA (earnings before interest, taxes, depreciation and amortization), and they cover the same fiscal year, yet the amounts differ. The note explains that the Credit Agreement definition permits addbacks, or items added back to earnings, that go beyond the company's measure. It names transaction costs, changes in deferred revenue and other items management treats as non-recurring.

The third row is a separate case. The note cautions that unlevered free cash flow cannot be compared with Consolidated EBITDA or with adjusted EBITDA. For investors who compare leverage math drawn from different documents, it recommends finding out which definition applies before quoting a multiple.